`CreateUserProfileEnrollmentUrl` is a dedicated IAM action on Claude Platform on AWS that authorizes `POST /v1/user_profiles/{id}/enrollment_url`. Five more `aws-external-anthropic` actions cover the other user profile routes:

| Action | Route |
| --- | --- |
| `CreateUserProfile` | `POST /v1/user_profiles` |
| `ListUserProfiles` | `GET /v1/user_profiles` |
| `GetUserProfile` | `GET /v1/user_profiles/{id}` |
| `UpdateUserProfile` | `POST /v1/user_profiles/{id}` |
| `DeleteUserProfile` | `DELETE /v1/user_profiles/{id}` |

CloudTrail treats all six as Data events.